The monthly count of users active in Chat and Cowork unified spans 28 rolling days in an unfiltered request, and 30 days when an `rbac_group_id` filter is applied. Its weekly counterpart spans 7 rolling days, and the daily one covers the requested day. Where Chat and Cowork unified is unavailable, the response leaves these counts out. Claude Enterprise organizations read them with a `read:analytics` key from the Claude API's Get Activity Summaries endpoint (`GET /v1/organizations/analytics/summaries`), as `chat_cowork_unified_monthly_active_user_count`, `chat_cowork_unified_weekly_active_user_count` and `chat_cowork_unified_daily_active_user_count`.